**`scheduled_review.py`**

`scheduled_review.py` is the companion script for the Claude Cookbook recipe "Build a scheduled repository reviewer", which uses the Claude Agent SDK for Python. It ships beside the notebook and contains the same review runner that the notebook builds, the code that streams the agent's messages and keeps the final session id and structured reply. This script is the file to deploy when the reviewer goes on a schedule such as cron.